Telling a user which part of a problem Claude is currently handling takes something other than a reasoning summary on Claude Sonnet 5.6 and Claude Opus 5.6. Both models hold each summary until the reasoning in its block is over. The Claude API's option for this purpose is thinking titles: set the thinking `display` value to `"titles"` instead of `"summarized"`, and read one title from every streamed `thinking_delta` event that contains text.